An aquarium's developer wants each failed upload of the tank-maintenance plugin labeled in a status panel, so that staff know whether the files reached the server. She asks which label belongs to which error.

For one Create a plugin or Create a version request in the Claude Platform Plugins API, the response gives four labels:

- **Not stored:** `400`, `401`, `403`, `413` and `429`.
- **Almost never stored:** `404` and `409`.
- **Stored:** `503` with `error_code: "registration_pending"`.
- **Might have been stored:** any other `5xx`, or no response at all.

These labels describe a single request. By default the SDK resends failed requests by itself, so one call in her code can involve several uploads, and she sees only the last response. An earlier attempt might have stored the files even when the final status belongs under "Not stored".